A 3D-printing bureau's agent slices a large model with one slow command. The monitoring script returns to the prompt partway through, although the browser console shows that the session is still busy.

A quiet stretch can cause this. A self-hosted Claude Managed Agents server can close a session's event stream once 10 minutes pass without events, even though the agent hasn't stopped working. A simple Python loop then has nothing more to read, and it doesn't reconnect by itself:

```python
with client.beta.sessions.events.stream(session_id) as stream:
    for event in stream:
        print(event.type)
```

So a closed stream doesn't prove that the turn finished. A script for long jobs needs its own reconnect logic, which has to allow for a newly opened stream delivering only later events. `ant beta:sessions connect` with the session ID shows the current status.